Anthropic's Zero Trust for AI agents guide lists government Zero Trust guidance by country. For Australia it names "Guiding principles of Zero Trust" (homeaffairs.gov.au), and for the United Kingdom "Introduction to Zero Trust" (NCSC.gov.uk). The United States has three entries: CISA's Zero Trust Maturity Model, the NSA's Zero-Trust Implementation Guides (ZIGs) and NIST SP 800-207.